# How to leave work running in the background with Claude Code

This guide follows the behavior introduced in Claude Code versions 2.1.196 through 2.1.200. The `claude agents` view lists agent sessions, and background agents can be launched from it.

1. **Launch the work.** Start a background agent from the agents view:

   ```bash
   claude agents
   ```

   Since 2.1.198, an agent launched this way that finishes code work in a worktree commits, pushes and opens a draft PR. It no longer stops to ask first.

2. **Let subagents run alongside.** Version 2.1.198 also made subagents run in the background by default, which had earlier been a gradual rollout. Claude keeps working during their run and is told when they are done. (That release made Claude in Chrome generally available as well.)

3. **Listen for events.** Sessions in `claude agents` fire the `Notification` hook from 2.1.198 onward. The event is `agent_needs_input` when a session needs input and `agent_completed` when it finishes.

4. **Decide what happens to unanswered questions.** From 2.1.200, an `AskUserQuestion` dialog does not auto-continue by default. To have it move on after an idle period, opt into the idle timeout in `/config`.

5. **Recover after interruptions.** Since 2.1.196, long-running commands and workflows in a background session survive when the session's process is stopped, restarted or updated. On Windows, background shells are handed off and not killed. If a daemon restart kills a worker, open the agents view again, and the worker resumes automatically from where it left off.